Five adjectives describe the quality bar for a Claude Code slash command that is distributed through a marketplace: it should be complete, tested, secure, performant and ethical. The plugin-dev plugin's command-development skill lists them under the heading Quality Standards, which follows Distribution Design and Marketplace Success in the best practices summary of its `marketplace-considerations.md` file.